A ceramics marketplace's listing assistant answers HTTP 422 to any agent notification that its code has no branch for. The logs show those unwanted messages arriving again shortly afterward, up to three times each.

With Claude Managed Agents webhooks (in beta on the Claude API and Claude Platform on AWS), the status code decides what follows:

- A `2xx` acknowledges the event.
- A `3xx` disables the endpoint on the first attempt, with no retry, because redirects are never followed.
- Other failures, such as this 422, count against the endpoint and are retried.

For each endpoint and event, Anthropic makes up to three attempts in total, spaced by jittered exponential backoff between 5 and 120 seconds. After the last failure, the event is dropped.

The handler should return a `2xx` for verified events that it chooses to ignore. An endpoint also receives only the event types it's subscribed to.